**What is Claude for Education, and which schools had it at launch?**

Claude for Education is a version of Claude tailored for higher education institutions. At launch, three institutions had campus-wide access: Northeastern University, the London School of Economics and Political Science, and Champlain College. The launch also included a feature called Learning mode and new programs for students. Anthropic announced it in "Introducing Claude for Education." It is aimed at a different audience from Claude for Teachers, which Anthropic offers to U.S. K-12 schools and districts, while Claude for Education is built for higher education.